Connecting AI agents to Zoho Analytics, and providing data analysis capabilities through a unified interface, is the job of a piece of middleware described in the Claude marketplace listing for the Zoho Analytics plugin. The listing calls this bridge the Zoho Analytics MCP Server (Beta), where MCP is short for Model Context Protocol and Beta marks the server's status.